**I'm writing a Claude Code mod that adds a new thing to `$`. Where are the types for it supposed to go?**

They belong in your mod's `types/index.d.ts`. A mod is a Claude Code plugin whose behaviour lives in a hooks module, and when it adds a noun to `$` in the `engine.create` fold, it owns that noun's types and keeps them in that single place, known as the noun contract. The contract is a declaration file with no imports. It exports the types the noun is built from, each named for the noun, and it declares the noun on `EngineInterface` in `claude-code`. The `telemetry` mod follows this pattern: its contract exports `Telemetry` and related types and declares `$.telemetry`.